**The `headers:` map on Claude apps gateway upstreams**

`headers:` is an optional map on Claude apps gateway upstreams, added in Claude Code 2.1.277 on September 18, 2026. Its purpose is to send static headers to a proxy that you run in front of a provider. Because the map is optional, an upstream does not have to include it.